A customer who wants Anthropic to bill the Claude usage that happens inside Gumloop, the AI agent platform, can arrange it by linking their Claude Platform organization in Gumloop. The option is open when that organization is billed directly by Anthropic. Gumloop's Claude Marketplace listing calls the arrangement linked billing and marks it as being in beta.